A new IT coordinator at a logistics firm was handed Claude Tag, the setup in which Claude works in the company's Slack, and spent an afternoon hunting for one page holding every option. No single page does. Claude Tag's settings live on claude.ai, split across several pages that each own a different kind of setting. Access and behavior belong to the admin page at `claude.ai/admin-settings/claude-tag`. Spend limits belong to the usage page at `claude.ai/admin-settings/usage/claude-tag`. A channel's instructions are reached through the **Configure** link in the footer of a Claude reply in that Slack channel. Personal connectors, set on each person's own claude.ai account, cover DMs and that person's own tasks in channels. Her developers also asked where to set up Claude Managed Agents. That product is not configured on these pages; it is configured separately on the Claude Platform.